**Three Audiences for Lazy AI Compared**

Lazy AI uses Claude to lower the barrier to entry for web development. Users describe an application in plain conversational prompts, and the platform takes on complex work such as generating code and deploying to the cloud. Anthropic's case study of Lazy AI describes three groups who stand to gain, each in a different way.

| Audience | What Lazy AI offers them |
|---|---|
| People with limited technical skills | A way to build functional web applications through prompts |
| Experienced developers | Room to focus on more complex, high-value tasks |
| Business teams | The ability to modify and tailor systems to their needs without relying heavily on engineering resources |

**Newcomers.** Formal training and coding experience were often prerequisites for professional web development, and Lazy AI aimed to open the field to new audiences.

**Experienced developers.** For this group, the goal of automating tasks like deployment was to free attention for harder work.

**Business teams.** Peter Szalontay, Lazy AI's Co-Founder & CEO, illustrated this case from his own position. He said that as a product manager he lacked the time to relearn coding, yet he could now prototype his software projects independently "without bugging our engineers."

The case study also reports how often the platform got a feature right without a retry. After Lazy AI integrated Claude 3.5 Sonnet, its success rate for first-attempt feature implementation was 73%, which allowed ideas to be realized faster and with fewer iterations.